**Q: The subjects in our identity tokens aren't useful for matching. Can I leave `subject_prefix` blank on a Claude API federation rule?**

You can, provided another qualifying matcher is set. A federation rule in Workload Identity Federation needs at least one of these three:

- `subject_prefix`
- `claims`, a map of exact claim values
- `condition`, a Common Expression Language (CEL) expression for complex logic

For your case, use `claims` if exact values identify the workload, or `condition` if the logic is more involved. An exact `audience` is also available and can be added to any of these, but it is not one of the three, so a rule with only `audience` misses the minimum. All matchers you configure must pass before Anthropic accepts the JWT.